A hook from a Claude Code plugin can run in a session where none of that plugin's skills or commands has been invoked. This is expected: loading the plugin into the session is what registers its hooks, and afterward each one responds to its event. If a hook runs more often than you want, the setting to tighten is the hook's `matcher`.